**The @mcp.tool decorator**

`@mcp.tool` turns a Python function into a tool on a Model Context Protocol (MCP) server built with the MCP Python SDK (version 1, `FastMCP`). The decorator sits directly above the function and sets two things: the tool's `name` and its `description`. The function's parameters define the tool's required arguments.

```python
from mcp.server.fastmcp import FastMCP
from pydantic import Field

mcp = FastMCP("DocumentMCP", log_level="ERROR")
docs = {"report.pdf": "The report details the state of a 20m condenser tower."}

@mcp.tool(
    name="read_doc_contents",
    description="Read the contents of a document and return it as a string."
)
def read_document(
    doc_id: str = Field(description="Id of the document to read")
):
    return docs[doc_id]
```

This tool has one required argument, `doc_id`.